A cloud engineer running Claude Code on Amazon Bedrock wants a model served by the Bedrock Mantle endpoint to show up in her team's model menu. After she adds its ID to the allowlist, it appears, but other versions of that family drop out.

Both effects come from `availableModels`, Claude Code's model allowlist. Entries that start with `anthropic.` are added to the `/model` picker as custom options, and with the Amazon Bedrock Mantle endpoint enabled, Claude Code routes entries matching the Mantle format to that endpoint. The setting still restricts the picker to listed entries. Because a Mantle ID embeds a family name, it counts as a specific entry and disables that family's wildcard entry, such as `opus` or `sonnet`. Her fix is to list, alongside the Mantle ID, the version prefixes or full IDs she wants to keep selectable.